**Zoom SIP URI with passcode: which scope?**

There are two classic OAuth scopes for it, `meeting:write:sip_dialing` and `meeting:write:admin:sip_dialing`. The classic scopes reference in the Zoom plugin for Claude (`partner-built/zoom-plugin` in `anthropics/knowledge-work-plugins`, drawn from Zoom's developer docs) gives both the same description, "Get CRC dial string with passcode", and associates each with a single API, Get a meeting SIP URI with passcode. Note the naming: both scopes begin with `meeting:write` even though the API is a "Get" call, and in the admin variant `admin` comes before `sip_dialing`. That API does not appear in the lists for the plain `meeting:read` or `meeting:write` scopes.